**Q: I'm new to this, so tell me if I've got it right: in the Claude Code Migration Kit, it's okay for the first translation of a file to be slow as long as it's faithful to the original?**

That's right, with one obligation attached. The kit's rulebook template, `templates/RULEBOOK.md`, has the first pass optimize for correct translation, not performance. A translation that the agent knows is slow but faithful is acceptable.

The obligation is to label it. The agent marks the spot with `PERF(port):` and writes one line on what the fast version would be, then moves on. `PERF(port):` is one of the template's greppable markers for deferred decisions, which later steps of the migration use as their queue.